**Two kinds of setup probe, one of them unreadable**

A test object under `transcripts/test-setup/*` can be written, have its versions listed and be deleted by the role that put it there, yet that role cannot fetch it. A test object under `verify/*` or `safeguards-data/verify/*` can be read back with `s3:GetObject` or `s3:GetObjectVersion`. The review-only Terraform file for an Enterprise Frontier Safeguards (EFS) bucket on Amazon S3 grants the first kind to the transcripts role when its `aws:SourceIdentity` is `anthropic-efs-transcripts-check`. The second kind belongs to the verify role, through `ProbeUnderVerifyPrefix`.